**`search_result`: valid in a user message and in a tool result**

The `search_result` block, which carries an application's retrieved text to Claude for cited answers, has two accepted positions in a Claude API request. One is the content of a user message, where it can sit next to a text block holding the question. The other is inside a tool result, the content an application sends back after running a tool. An application can use whichever position matches the point at which it obtains the text.